**`callqueueanalytics` and `getCallQueueRecordings`**

`callqueueanalytics` and `getCallQueueRecordings` are two GET operations in the Call Queues tag of the Zoom Phone API. The first, written entirely in lowercase, lists call queue analytics from a path that takes no queue ID. The second gets the recordings of the queue named by `callQueueId`. Both are listed in the Phone reference of the partner-built Zoom plugin in Anthropic's knowledge-work-plugins repository.

```
GET /phone/call_queue_analytics                   callqueueanalytics
GET /phone/call_queues/{callQueueId}/recordings   getCallQueueRecordings
```